Anyone who is able to push to your branch, or merge to the base branch, can run programs on your machine using your credentials while Claude Code is tending your pull request. Think through who holds either kind of access, and go ahead only if you trust every one of them. This warning applies to the watch, the ongoing check-and-fix work of the `/ship` and `/steward` commands.